**How to give a Claude Managed Agents session a GitHub repository (Java SDK)**

An agent that works on code needs the code in its session. In Claude Managed Agents, a GitHub repository reaches a session as a *session resource*, and the resource is supplied in the `client.beta().sessions().create(...)` call that starts the session. These calls live in the beta namespace of the Java SDK.

1. Have the agent, the environment and the vault ready. A session needs an agent that already exists, so create the agent once during setup and reuse its ID.
2. Import `BetaManagedAgentsGitHubRepositoryResourceParams` from `com.anthropic.models.beta.sessions`. This class describes one repository.
3. Fill in its three builder values. `.url(...)` is the address of the repository, `.mountPath(...)` is the path at which the repository is mounted, and `.authorizationToken(...)` is a GitHub token.
4. Attach the vault with `.addVaultId(vault.id())`. The vault holds the GitHub MCP credential, which is separate from the token on the resource.
5. Pass the built resource to `.addResource(...)` and create the session.

```java
import com.anthropic.models.beta.sessions.BetaManagedAgentsGitHubRepositoryResourceParams;

var session = client.beta().sessions().create(SessionCreateParams.builder()
    .agent(agent.id())
    .environmentId(environment.id())
    .asyncTools(BetaManagedAgentsSessionAsyncToolsEnabledParams.builder().build())
    .addVaultId(vault.id())
    .addResource(BetaManagedAgentsGitHubRepositoryResourceParams.builder()
        .url("https://github.com/org/repo")
        .mountPath("/workspace/repo")
        .authorizationToken("ghp_your_github_token")
        .build())
    .build());
```

Here `agent`, `environment` and `vault` are the objects returned by their own create calls. With these values, the repository at `https://github.com/org/repo` is mounted at `/workspace/repo`, and `"ghp_your_github_token"` is a placeholder for a real GitHub token.